A deputy director at a regional water utility has agreed to let her security staff try Claude. Her board will ask for a report after the first month, and she does not yet know what the team should do in those weeks or which numbers would show how it went.

Anthropic announced the webinar "Best Practices for Government: Cyber Defense and Incident Response with Claude" as covering that opening period. Among its listed topics was "Actionable takeaways for your first 30 days, including what to measure." The item addresses both of her gaps: steps for the first 30 days and measurements to track. Anthropic also said attendees would leave with best practices and takeaways to try with their own team. The session was scheduled for January 27, 2027, from 9:00 to 9:45 AM PT, so she could send the team lead who will own the report.